Pins showing shelf locations keep drifting in a warehouse inventory app. It sends 4000x3000 phone photos to a Claude 4.7 model, and the conversion code assumes that Claude shrinks the longer side to 2576 px, giving 2576x1932.

That assumption checks only one of two limits. Claude resizes an oversized image to the largest size that keeps the aspect ratio and fits both the long-edge limit and the visual-token limit. For Claude 4.7 and later models these are 2576 px and 4784 tokens; for all other models, 1568 px and 1568 tokens. An image costs `ceil(width / 28) * ceil(height / 28)` tokens, so 2576x1932 would cost 92 × 69 = 6348, far over 4784. The size that fits is 2212x1659, at 4740 tokens. For most photos and screenshots the token limit decides, so the app must compute the resized size against both limits.